**Stating where the requesting agency is located**

A detective emailing Anthropic for records should say where the agency is, and a city name alone does not cover what Anthropic asks for. The email should give the country, city, state or province, zip or postal code, and address of the law enforcement agency. Together these make up the location portion of a law enforcement request, which agents authorized to gather evidence for an official investigation may send to Anthropic.